**Q: If a tear sheet from the S&P Global skill spills past its page limit, I take it content gets cut instead of the text being squeezed smaller?**

Yes. The tear-sheet skill in anthropics/financial-services gives each audience's reference file a default page length and a numbered cut order. When the rendered document exceeds its target, Claude is instructed to apply the cuts in that order and not to shrink font sizes or margins below the template minimums. The skill calls the cut order "a strict priority stack": section 1 in the list is cut completely before section 2 is touched. The default targets, which a user can override, are 1 page for Equity Research and 1-2 pages for IB/M&A, Corp Dev and Sales/BD.